**Q: My self-hosted Managed Agents worker is started and sitting there. How can I tell whether it's really connected before I send it a session?**

Read the environment's queue stats and look at `workers_polling`. A value of at least 1 means a worker, the process serving your `self_hosted` environment in Claude Managed Agents (beta), is connected. With the Python SDK:

```python
client = anthropic.Anthropic()

stats = client.beta.environments.work.stats(environment_id)
print(f"workers_polling={stats.workers_polling}")
```

Set `environment_id` to the environment's ID. On the Claude API, run this from your own machine rather than the worker host, with `ANTHROPIC_API_KEY` set to your Claude API key. The environment key, which the worker uses to authenticate to its queue, is the wrong credential for this call.